**`anyio` and async-only helpers in the Anthropic Python SDK**

`anyio` is the library that async helpers in the Anthropic Python SDK use, including `anyio.Path` and `anyio.to_thread.run_sync`, so that they work under any event loop the client supports. The repository's CLAUDE.md says not to call `asyncio` directly or block on `pathlib` I/O. A helper that only works async goes on the `Async*` resource alone, as `AsyncWork.worker` does, and contributors don't add a sync method that casts the client.